**In Claude Managed Agents, my understanding is that an agent with subagents enabled can make up its own agents for threads unless I turn that off. Correct?**

Correct. Agents defined that way are called inline agents: the agent defines them when it spawns a session thread, and they are not saved. The optional `inline_agents` field in the subagents configuration controls whether the agent can do this, and it defaults to enabled. This configuration therefore allows inline agents:

```json
{"type": "enabled"}
```

Turning the feature off comes with a condition. If `inline_agents` is disabled, `predefined_agents`, the list of saved agents that the agent can spawn as session threads, must name at least one agent.